**Worked example: an expired server certificate on a Helm install of an MCP tunnel**

A team runs a Claude Enterprise MCP tunnel from the Helm chart under the name `mcp-tunnel`, and its server certificate has expired. On a research preview tunnel, what follows would require release 3.0.0 or later.

The operator first asks who issues the certificate. Here the tunnel's setup component does, so its renewal steps apply. Had the team issued the certificate, the team would renew it and skip these steps. The last setup run succeeded, so there is no need to run setup again beforehand, which a failed run would require.

She starts a one-off Job from the renewal CronJob:

```bash
kubectl -n mcp-tunnel create job renew-now --from=cronjob/mcp-tunnel-cert-renew
kubectl -n mcp-tunnel wait --for=condition=complete job/renew-now --timeout=120s
kubectl -n mcp-tunnel logs job/renew-now
kubectl -n mcp-tunnel delete job renew-now
```

The log shows `setup did not finish the change to a new CA`. This message and `run init first` share a fix that depends on who created the certificate authority (CA). The setup component created this one, so she runs setup with a new token. With a CA that the team had created, she would run setup again with no token.

She repeats the four commands. The renewal skips this time, which is expected when setup has issued a new certificate.

Some pods are still in `Init`, so she deletes each of them to make it restart. Last, she looks for what stopped the daily renewal: she reads the logs of the CronJob's failed Jobs and checks the `cert-renew` rule in the egress policy.